**`nft list table inet claude_runner`**

This command checks the runner egress rule for a Claude Code self-hosted runner that runs directly on a VM. Confirm in its output that the rule is loaded and lists the address of the self-hosted Agent Proxy (public beta):

```bash
sudo nft list table inet claude_runner
```

The rule itself is applied by the runners' own tag, account, or pod selector, and it must be in place before any runner it selects starts. Each time you start a runner, give it the proxy's address and hosts entry.